An account closure in your product calls for cleanup on the Claude API side, and so does an end customer's request to have their data erased. In both cases, the record to remove is the user profile you created for that customer. If they're departing, make sure their requests no longer carry the profile's ID before you remove anything. Once the ID has stopped going out, finish with `DELETE /v1/user_profiles/{id}`, which can't be reversed.